As the network administrator for a small accounting firm, Dana locks down outbound traffic by default. A colleague building an invoice-sorting tool on the Claude API reports a connection error whenever the tool runs in the office. He has been tethering to his phone to get around it.

Dana can replace the tethering with a proper fix. One remedy for a Claude API connection error is to configure the firewall or network settings so that they allow the connection to the Claude API endpoint, the address that receives API requests. She first checks which firewall rule or network restriction is blocking the traffic, then changes the settings to permit it. When her colleague tests again, he should make sure that no VPN is in use, because a VPN is another potential cause of the same error.